**Q: Any flag to bypass the gate when drafting a C&D with the ip-legal plugin?**

There is none. The `/ip-legal:cease-desist` skill in Anthropic's claude-for-legal repository says its send-mode gate runs every time. The gate is the check that comes before any final draft of a cease-and-desist letter is written to disk, and it surfaces the approver and automatic escalations from the practice profile's approval matrix. The skill provides no `--skip-gate` flag, and it adds that even with such a flag it would log the skip in the draft file. The gate also runs anew when a received letter's triage is handed off to send mode for a firm response.